Kenji, an office IT technician, is watching Claude cut small pieces out of a scanned purchase order to inspect each blank. He wants to know how the size and position of each piece are chosen, and whether every blank needs its own.

These cuts are the zoom refinement step of Approach B, the visual method for scanned PDFs in FORMS.md of the pdf skill (anthropics/skills repository). The ImageMagick command is:

```bash
magick <page_image> -crop <width>x<height>+<x>+<y> +repage <crop_output.png>
```

Here `<x>, <y>` is the top-left corner of the crop region, set to the rough estimate of the field's position minus padding. `<width>, <height>` is the size of the region: the field area plus about 50px of padding on each side. The refinement is repeated for each field, but FORMS.md says to group nearby fields into single crops when possible, so neighboring blanks on Kenji's order can share one.